Find, select, retrieve, analyze: these four steps can all happen within a single Claude Messages API request. For a prompt about recent quantum computing articles, `claude-opus-5-6` searches for relevant pieces, picks the most promising results, pulls in the full content, and writes a detailed analysis that includes citations. The request makes this possible by enabling both the web search tool and the web fetch tool.